**`spend_limit_increase_requests` on a Claude apps gateway**

`spend_limit_increase_requests` names a set of Anthropic endpoints that a Claude apps gateway does not serve. The gateway's admin API follows the conventions of Anthropic's Admin API and offers endpoints under `/v1/organizations/spend_limits` plus a cost report, but these are not among them. An administrator raises a developer's cap on the gateway by updating it with `POST /v1/organizations/spend_limits`.